**Design note: tying conditional egress rules to configuration in Claude Code self-hosted environments**

Our runners execute Claude Code cloud sessions inside our network through self-hosted environments, a public beta on Team and Enterprise plans. Four groups of hosts are needed only under a particular configuration, all on port 443. We record each firewall rule next to its condition so that a rule exists only while the condition holds.

| Destination | Purpose | Needed when |
| :- | :- | :- |
| `http-intake.logs.us5.datadoghq.com` | Anthropic operational metrics | `CLAUDE_CODE_BYOC_ENABLE_DATADOG=1` is set |
| `browser-intake-us5-datadoghq.com` | Anthropic error-report uploads | Error reporting is enabled for the session's account |
| `*.frame.claudeusercontent.com` | The Artifact tool | The tool is available for sessions in the organization |
| Cloud provider endpoints | Model requests, model lookups, renewing credentials | The runner sends model requests to Amazon Bedrock or Google Cloud's Agent Platform |

The two Datadog hosts are controlled in different ways. Metrics are opt-in, since they are off by default in self-hosted environments. Error reports follow the account's setting and are suppressed by `DISABLE_ERROR_REPORTING=1` or `DISABLE_TELEMETRY=1`.

Artifact availability has defaults that vary by plan, and there is an organization setting for it. To make the outcome independent of that setting, an operator can set `CLAUDE_CODE_DISABLE_ARTIFACT=1` on the runner, which keeps the tool disabled and removes the need for the wildcard rule.

The last row depends on where model requests go. `bedrock-runtime.us-east-1.amazonaws.com` and `aiplatform.googleapis.com` are examples of such endpoints. A runner that uses neither Amazon Bedrock nor Google Cloud's Agent Platform needs no rule from this row.